Setting a task budget on the Claude API takes two additions to a request: a `task_budget` object inside `output_config`, and the beta header `task-budgets-2026-03-13`. The budget is an advisory token total for the full agentic loop. This Python SDK call streams from claude-opus-5-6 with high effort and a 64,000-token budget, then collects the final message:

```python
client = anthropic.Anthropic()

with client.beta.messages.stream(
    model="claude-opus-5-6",
    max_tokens=128000,
    output_config={
        "effort": "high",
        "task_budget": {"type": "tokens", "total": 64000},
    },
    messages=[
        {"role": "user", "content": "Review the codebase and propose a refactor plan."}
    ],
    betas=["task-budgets-2026-03-13"],
) as stream:
    response = stream.get_final_message()
```